Every network interface serves `/healthz` and `/metrics` by default on the Claude Code self-hosted orchestrator, the autoscaling process of self-hosted environments (public beta for Team and Enterprise plans). From v2.1.334 onward you can limit both endpoints to loopback, with the consequence that any client reaching them over the network will fail to connect. The flag for this is `--health-host`, and it must be given exactly `127.0.0.1`. A different address causes an exit when the orchestrator starts.

```bash
claude self-hosted-runner orchestrator --health-host 127.0.0.1 --hooks-dir ./hooks
```